**Q: A plugin's stdio MCP server failed to start in my `claude -p` job. I reran the job right away and the tools were still missing. Why?**

When a stdio Model Context Protocol (MCP) server fails its first connection in a `claude -p` run, Claude carries on without that server's tools, and the usual way to retry is to start the run again. Plugin-provided servers add a delay: after a failure, new Claude Code runs skip the connection for 15 minutes. Your immediate rerun fell inside that window, so wait 15 minutes and then run it again.

Agent SDK sessions differ. Claude also continues without the tools after a failed first connection, but you retry by reconnecting the server from your code.